The complete set of methods that a Zoom Windows SDK listener has to implement can be read from the SDK's own header. Each declaration ending in `= 0` is pure virtual and needs an implementation, as in this abbreviated line:

```cpp
virtual void onMeetingStatusChanged(...) = 0;  // Must implement!
```

For a meeting listener, that means opening `meeting_service_interface.h`, locating `class IMeetingServiceEvent` and covering every such method. The Zoom plugin for Claude lays out these steps in "Common Build Errors and Solutions" under the heading "How to Find All Required Methods".